Does the handler let an unfamiliar `type` or field value through? Does the schedule pick up an activity that turns up in the feed after newer ones were already read? These are the two questions to ask of code that ingests the entire Activity Feed from Anthropic's Compliance API. Such code receives attestation changes already, unless `activity_types[]` filters them out, but it needs a yes to both questions. Together they make up the unrecognized-values check and the late-activities check for Security posture activities, type `org_security_control_attestation_updated`.